# Questions and Answers: The Maryland Community Compass Tool Set

**Who made Maryland Community Compass?**
It was built by the Maryland State Innovation Team, working in partnership with Anthropic.

**How does Claude reach its data?**
Claude uses the platform's MCP server, a service that exposes more than 20 tools. With them, Claude can answer questions about any address, parcel, or geography in Maryland.

**Can the tools change anything?**
No. The tools are read-only.

**Is a login needed?**
Authentication is not required, though requests have to originate from a US-based network.

**Which tools deal with funding?**
The funding-related tools are `search_funding`, `recommend_programs`, and `get_program_details`. They relate to the Find Funding feature, which offers full-text search, filters, and profile-based recommendations to help put together a project's capital stack, the set of funding sources behind it.

**Which tools look up information about a place?**
Besides `geocode_address`, the server has a family of lookup tools:

```
lookup_parcel
lookup_environmental
lookup_historic
lookup_natural_resources
lookup_vacancy_notices
lookup_neighborhood_indicators
```

**Are there general-purpose tools?**
Three utility tools are not named for a single subject: `get_statistics`, `list_filter_options`, and `get_data_sources`.

**What else is on the server?**
The remaining tools concern zoning ordinances and community plans. Examples are `search_zoning_text` for zoning and `search_community_plan_text` for plans.